# Reference Sheet: The Alma Connection's Tools and Context

Alma, an AI nutrition coach, appears in the Claude marketplace with an "Add to Claude" option and a set of five tools. A tool here is a named function that the Alma connection makes available in Claude. The names are:

```
get_user_profile
get_meal_data
get_alma_score_data
get_goals
get_weight_history
```

All five names begin with `get_`, and the rest of each name points to a kind of data: the user's profile, meal data, Alma Score data, goals, and weight history.

**The context Alma says it carries**

According to Alma's marketplace listing, connecting Alma to Claude brings a user's full nutrition context into Claude conversations. The listing names four components of that context: meals logged, nutrient gaps, Alma Score trends, and coaching history. Two of these match tool names closely, since meals logged corresponds in name to `get_meal_data` and Alma Score trends corresponds in name to `get_alma_score_data`.

**What a connected user can do**

With Alma connected, the listing describes three uses:

- asking Claude questions about the user's actual diet;
- getting personalized guidance;
- closing nutritional gaps faster.

As an illustration, a user who has logged meals in Alma and connected it to Claude might ask which nutrient gaps show up in those meals, or how their Alma Score has trended. Questions of that kind concern the user's own logged diet, which is what Alma's listing means by "your actual diet."